After an abrupt kill of a self-hosted Claude Managed Agents worker (beta), expect two problems: recent memory edits missing from the store, and store directories still sitting under `/mnt/memory/`. Both follow from the skipped teardown, which a graceful stop would have run. The leftover directories matter later, since a worker fails a work item when something already exists at a store's mount path. The edits are vulnerable because the agent's `write` and `edit` tools alter only the local copy until an upload happens.